An app that summarizes city council transcripts sends Claude very long prompts. Its developer wants that text in her traces but worries that huge payloads will bounce off the proxy in front of her monitoring service.

OpenTelemetry tracing for the Claude API already caps the size. In Full content mode, where prompts and responses are included, each span (one step in a trace) holds up to 0.75 MB of content by default. The figure satisfies two constraints. It has room for a 200k-token context window of English text, and it stays under the 1 MB request limit that many observability platforms and proxies enforce.

If she selects a partner platform as the **Provider** in the Console, the Console sets a limit which that platform accepts. Content over the limit is shortened, and the span gets `anthropic.content.truncated` set to `true`.